Reviewing a pull request for a community theater's box-office chatbot, a volunteer asks what the new deploy account is allowed to touch. The resource has only a name, so the answer isn't visible there.

An Anthropic service account is purely an identity. Its abilities derive from two other places: the workspaces that it is a member of, and the federation rules that target it. A token issued through a rule receives only the overlap of what the rule's `oauth_scope` permits and what the account's `organization_role` permits.

In the Anthropic Terraform provider, `organization_role` is an optional argument that sets the account's role in the organization. This resource omits it, so the role is `developer`:

```hcl
resource "anthropic_service_account" "ci" {
  name = "box-office-ci"
}
```